Executor-side caching is one of two independent prompt caching layers in the Claude API's beta advisor tool, the other being advisor-side caching. The executor is the model that does the task and receives advice in an `advisor_tool_result` block. That block can be cached like any other content block, and a `cache_control` breakpoint set after it in a later request hits. Results delivered as `text` and as `encrypted_content` cache identically, since the executor's prompt always holds the plaintext advice.